**Q: In what order do I build things with Claude Managed Agents? Session first, or agent first?**

Agent first. The basic workflow in the Claude Managed Agents beta has four steps: create an agent, set up an environment, start a session, then stream the agent's responses.

Those steps line up with the four core concepts:

1. **Agent:** the model, system prompt, tools, MCP servers and skills.
2. **Environment:** the configuration for where sessions run, either an Anthropic-managed cloud sandbox or a self-hosted one.
3. **Session:** a running instance of the agent within an environment, working on a specific task.
4. **Events:** the messages passed between your application and the agent, such as user turns, tool results and status updates.

A session comes third because it is an agent running inside an environment.